**Troubleshooting guide: a hookify rule that misfires**

Hookify rules, from the hookify plugin in anthropics/claude-plugins-official, are `.local.md` files whose YAML frontmatter contains a regex `pattern`. The writing-hookify-rules skill names the common pitfalls, and each one has its own symptom.

**Does the rule trigger on unrelated text?** The pattern may be too broad. A pattern of `log` catches "log" but also "login", "dialog" and "catalog". The skill's replacement targets actual logging calls:

```yaml
pattern: console\.log\(|logger\.
```

**Does the rule miss cases it should catch?** It may be too specific. With `pattern: rm -rf /tmp`, only that exact path matches. The better version drops the path and tolerates extra whitespace:

```yaml
pattern: rm\s+-rf
```

**Is the pattern wrapped in quotes?** Check its backslashes. A quoted YAML string (`"pattern"`) needs them doubled, for example `\\s`, whereas the unquoted form `pattern: \s` works as-is. Leaving patterns unquoted is the skill's recommendation.

**Unsure what the pattern really matches?** Try it against sample text before relying on it, with Python directly or with an online tester like regex101.com set to the Python flavor:

```bash
python3 -c "import re; print(re.search(r'your_pattern', 'test text'))"
```

**Ready to apply the fix?** Open the rule's `.local.md` file, adjust the pattern or the message, and test right away, since edits take effect on the next tool use.

**Need the rule out of the way?** For a temporary pause, set `enabled: false` in the frontmatter, which keeps the file. To remove the rule permanently, delete its `.local.md` file.